The size limits of the Claude Message Batches API apply per batch, meaning one group of Messages API requests submitted for asynchronous processing. A batch may contain up to 100,000 requests, and it may be up to 256 MB in size. A workload that goes beyond the request count or the size limit has to be divided among several batches.